Suppose you run self-hosted Claude Managed Agents with its Docker Compose stack and need port 8400 on an address other than loopback. As shipped, the stack publishes that port on the Docker host at `127.0.0.1`. The variable that picks another address is `CMA_PUBLISH_ADDRESS`, and it belongs in `.env`. Check the engine version as well: use Docker Engine 28.3.3 or newer, since loopback-published ports are reachable from the host's local network under some older releases.